**`auto`, `none`, `any`, `tool`: compatibility with extended thinking**

The four `tool_choice` values in the Claude API divide into two groups when thinking is on. `auto` and `none` are compatible with adaptive thinking and with extended thinking, which is deprecated. `any` and `tool`, the values that force a tool call, produce a 400 error when combined with extended thinking. Adaptive thinking accepts `any` and `tool` except on models that don't support forced tool use, though the response then has no thinking block.